**I assumed an auto-resumed turn in Claude Code always includes the tool calls that were running when things stopped. Some of mine are gone. Is that a bug?**

It's expected. When `CLAUDE_CODE_RESUME_INTERRUPTED_TURN` continues a turn that ended midway, the interrupted tool calls can be dropped first. To retain them, set `CLAUDE_CODE_RESUME_SHOWS_CUT_OFF_CALLS` to `1`, available in Claude Code v2.1.309 or later. The calls then stay in the turn, marked as cut off.

```bash
export CLAUDE_CODE_RESUME_INTERRUPTED_TURN=1
export CLAUDE_CODE_RESUME_SHOWS_CUT_OFF_CALLS=1
```

This isn't a guarantee for every call. Even with the value `1`, Claude Code can still drop some, for example calls to subagents, skills, workflows, and tools that wait on a person.